**To save effort, may I copy parameters out of Claude's incoming connector request when building my own request to `auth.claude.com`?**

No. Reuse nothing from Claude's request. Sign-up with Claude from a connector (in beta) involves two separate requests: Claude asks your authorization server for access to the person's account, and your server asks `auth.claude.com` who the person is. Build the second one the way you build a regular sign-in-with-Claude request, with a few changes. Its redirect URI must be the one that points to your authorization server. Its `state` is the new random value under which you saved Claude's request, and your `nonce` and code verifier are stored under that value. Leave `offline_access` out of `scope` as well.